**Pulling out the reply when thinking may precede it**

On Claude Opus 5.6, thinking is always on, and a Messages API response may place a `thinking` block before the answer. To find the answer wherever it sits, filter `content` by block type, as this Python SDK code does:

```python
import anthropic

message = anthropic.Anthropic().messages.create(
    model="claude-opus-5-6",
    max_tokens=1024,
    messages=[{"role": "user", "content": "Hello, Claude"}],
)
answer = next(block.text for block in message.content if block.type == "text")
```

The generator passes over blocks of other types and stops at the one being sought, the `text` block.